**Q: When Claude uses the browser toolset through the Messages API, what does a tool call look like? Is every action a different shape?**

The envelope is the same for every action. `BrowserToolUseBlock` is a union of block types, one per browser action, such as `find`, `screenshot` or `left_click`. Every variant carries six fields:

- `type`, which is `"tool_use"`
- `id`, a string
- `caller`, a `ToolUseCaller` that says which party invoked the call: the model directly, or a server tool on its behalf
- `input`, an object whose shape depends on the action
- `name`, the action itself, for example `"find"`
- `toolset_name`, which is `"browser"`

Read `name` to learn which action was requested and therefore which `input` type to expect. A block named `"find"` holds a `BrowserFindInput`, and one named `"screenshot"` holds a `BrowserScreenshotInput`.